Marketing at a tattoo-studio booking platform loves the label "Ink & Aftercare 2.0", and a developer is about to use it as the identifier for the aftercare guidance she is packaging for Claude.

That package is an Agent Skill, and its identifier is the `name` field in the YAML frontmatter of `SKILL.md`. A valid `name` contains only lowercase letters, numbers and hyphens. The marketing label fails because of its capital letters, spaces, ampersand and period. A compliant version replaces the separators with hyphens:

```yaml
---
name: ink-aftercare-2
description: Writes tattoo aftercare instructions for clients. Use when the user asks about healing, cleaning or touch-up timing.
---
```

Having the right characters is not sufficient on its own. The `name` also cannot use reserved words, cannot contain XML tags, and must stay within 64 characters. The character restriction applies to `name`, so fuller wording belongs in `description`, which allows up to 1,024 characters.